Three rows for one work order do not necessarily make three duplicates. Rows collide only when work order, shift and production day all match, which is the tab's grain, so a row for the same work order on another shift falls outside the duplicate. The count comes from the query, the report gives the total row count alongside the colliding count, and the filter is visible in the figures block. Claude follows this method under the `morning-plant-pulse` skill of Anthropic's Claude for Manufacturing plugin.